Vault credentials are not read once and then frozen for the life of a Claude Managed Agents session. The platform re-resolves them periodically, during a session as well as during the lifecycle of the vault, which is the collection of credentials stored for an end user. As a result, rotating, archiving or deleting a credential takes effect in sessions that are already running, with no restart. Managed Agents is in beta and requires the `managed-agents-2026-04-01` header.